**Getting an MCP App server running at `http://localhost:3001/mcp`**

The address `http://localhost:3001/mcp` is where a locally started MCP App server listens by default, when the TypeScript project follows the setup of the Model Context Protocol "Build an MCP App" guide. Reaching that state takes two steps: bundling the UI, then launching the server. The project's `build` and `serve` npm scripts do this, and the way to chain them depends on the shell. Windows PowerShell uses a semicolon:

```powershell
npm run build; npm run serve
```

On macOS and Linux, `&&` joins them:

```bash
npm run build && npm run serve
```